Picture a release engineer who maintains a repository in the Model Context Protocol (MCP) project. He tries the project's common way of doing a routine task, hits an error, and quietly goes back to his own shell script without telling anyone. That silence hides what the MCP Infrastructure Working Group wants to see. The group builds MCP's shared infrastructure and automation, and one of its success criteria is that maintainers use shared workflows for common tasks, with the group tracking adoption and failures. A shared workflow is meant to make resources easy to create, manage, and remove. Since the group tracks tasks in GitHub issues in the relevant repositories, the engineer can describe the failure there. The group does not require migrations without agreement from a service's owners.